**I'm writing a change ticket to enable risk detection, the feature that reviews agent sessions, on our self-hosted Claude Managed Agents install. Which dependencies should the ticket list?**

List these three:

- **Server release:** it has to be a self-hosted Claude Managed Agents release that includes risk detection. If yours doesn't, upgrade the server.
- **Role:** whoever enables the feature in the console needs the `admin` role.
- **Model access:** the server's inference credential must be able to call Claude Haiku 5.5, model ID `claude-haiku-5-5`, at your inference provider.

Add a note on cost as well: the first check begins as soon as you click **Turn on for all agents**, sends recent session content to that provider, and is billed to you.